Before a service account can send messages to Claude Models on Google Cloud (Anthropic managed), it needs a Google Cloud IAM role that allows creating and changing workspace resources. Roles for this product are granted at the project level, so the grant is a policy binding on the project that names the service account as the member. The role to bind is Claude User, `roles/claude.user`, as this gcloud CLI command does:

```bash
gcloud projects add-iam-policy-binding my-project-id \
  --member="serviceAccount:my-app@my-project-id.iam.gserviceaccount.com" \
  --role="roles/claude.user"
```